**Getting a Claude request into the same trace as a request handler**

*Each incoming request to our service has its own OpenTelemetry span. Do I have to pass that span's ID to the Anthropic TypeScript SDK so the Claude API's span lands in the same trace?*

What connects them is where the call is made. Call the SDK from inside your own span, for example within a `tracer.startActiveSpan` callback, and the Claude API span becomes part of your trace. Three levels result. Your application's span is the outermost, it contains the span from the Anthropic SDK, and the SDK span contains the API span.

Two pieces of setup support this. A context manager registered with `context.setGlobalContextManager` lets SDK spans nest under yours, and the propagator registered with `propagation.setGlobalPropagator` is what the SDK uses to send the `traceparent` header.